**How Claude Code runners authenticate to a self-hosted environment**

Runners in a Claude Code self-hosted environment (public beta, Team and Enterprise plans) need a credential to authenticate and register with their environment, the named group that sessions are routed to. All of them share one. The admin UI shows it under the label **environment key**, and only once, at the moment of environment creation, so that is the time to capture it. The term for this shared credential is the environment secret.